**Which `Terminating` pod is my session's?**

To match `Terminating` pods to a session on a Kubernetes deployment of self-hosted Claude Managed Agents, start with every pod that carries the sandbox role label:

```bash
kubectl -n cma get pods -l anthropic.com/role=sandbox -o wide
```

Each pod's session ID comes from a log search, and a second form with `--previous` is for when the first prints nothing:

```bash
kubectl -n cma logs <pod> -c fetch | grep "assigned session"
kubectl -n cma logs <pod> -c fetch --previous | grep "assigned session"
```

When neither read of the `fetch` container's log yields an ID, assume that the pod belongs to your session.